**One call starts early, the next one waits**

Ingrid switched on early tool execution in her office-automation agent. Watching the timing, she sees that some calls belonging to a toolset begin during streaming while others sit idle until the reply is done. She also wants to know whether her approval prompt is being skipped.

The option she set is `runToolsEagerly: true`, used with `stream: true` on the beta tool runner (`anthropic.beta.messages.toolRunner()`) in the Anthropic TypeScript SDK. It normally starts each tool as soon as the model finishes writing its call.

Toolset calls have an extra condition. A toolset's call starts early when the toolset's earlier calls have ended. If an earlier call has not ended, the new call waits for the reply. That rule explains the mixed timing in her logs.

Her approval step is unaffected: the toolset's `confirm` is still asked before each call runs.